**Troubleshooting: the Activity Feed and file metadata show different label data**

This entry covers exports that combine two Compliance API sources for Microsoft Purview sensitivity labels (MIP labels, in beta for Claude Enterprise). A label classifies a file, for example as Confidential, and appears in the `labels` array of `purview_sensitivity_labels`.

**A chat file has a name in one source and only a GUID in the other.** This is expected. Get file metadata, the `files` entries of Get chat messages, and the `claude_file_uploaded` activity can all carry labels, but the Activity Feed leaves out `label_name`. Match entries on `label_id`, the GUID that every entry has.

**Neither source has a name.** Uploads from before December 9, 2026, have no `label_name`, and some newer files don't store one. It can be `null` or absent, like `entra_tenant_id`, `set_at`, and `has_protection`.

**The name doesn't match Purview.** `label_name` is whatever name the file stores, which can differ from the label's display name. List your labels in Microsoft Purview and look up the `label_id`.

**The feed has a label for a project file, but metadata has none.** File metadata and chat messages never populate the field for project files; it is absent or `null`. The `claude_project_file_uploaded` and `claude_project_document_uploaded` activities might show the label.

**No source has a label.** Check how the content reached Claude. Some content that arrives only as text has no labels in any of these places, including:

- text from Claude connectors
- Word and PowerPoint files in a project on claude.ai
- Word and PowerPoint files in a chat where code execution is off